**Q: How detailed should my prompt be for Claude's PowerPoint skill? Is "make a portfolio deck" enough, or should I spell things out?**

The Claude Cookbook's investment committee example for the `pptx` skill spells things out slide by slide. Its prompt, in the Python financial Skills notebook, states the slide count first, then gives every slide a title, content and layout, and closes with a design instruction. An abridged version:

```text
Create a 5-slide investment committee presentation:
Slide 2 - Portfolio Overview:
- Title: "Portfolio Performance Summary"
- Two-column layout:
Left - Key Metrics:
Right - Bar chart of top 5 holdings by value:
Slide 3 - Sector Allocation:
- Title: "Asset Allocation & Diversification"
- Pie chart showing:
Use professional investment presentation design.
```

The full prompt lists the metrics and chart values beneath those lines.